**Fifty inventory lookups inside one script: do all fifty responses fill up the context window?**

*Trying programmatic tool calling on the Claude API, and I'm worried it merely hides the same context bloat.*

None of the fifty individual responses enters Claude's context. With programmatic tool calling, Claude writes a script that runs in the code execution container, and each tool result returns to that script. The code deals with the results through ordinary control flow, for instance looping over the warehouses and keeping only those that are out of stock. What reaches Claude is the script's final output and nothing else.

Standard tool use behaves differently: there, every one of the fifty results would enter Claude's context before the next call.